A hand-written lookup table sits in the code of a fitness-coaching app. It is meant to record which Claude model and platform pairs can't take an ordinary prompt-and-reply request, and nobody has managed to fill in a single row.

The table stays empty because the Claude Messages API has no such exclusions listed. Its status is "Available" for all models on every platform that supports it: the Claude API, Amazon Bedrock, Amazon Bedrock (bedrock-runtime), Claude Platform on AWS, both variants of Claude Models on Google Cloud (Anthropic managed and Google managed), and Microsoft Foundry.

The team can drop the table and send requests directly. This basic call uses the Python SDK and `claude-opus-5-6`:

```python
import anthropic

message = anthropic.Anthropic().messages.create(
    model="claude-opus-5-6",
    max_tokens=1024,
    messages=[{"role": "user", "content": "Suggest a ten-minute warm-up."}],
)
print(message)
```